**Request to the cloud infrastructure team: resources for Sealed Safety Data storage**

To: cloud infrastructure
From: AI platform group

We plan to turn on customer-owned storage, which is part of Anthropic's Enterprise Frontier Safeguards (EFS). With it, a workspace's Sealed Safety Data is kept in a bucket in our own cloud account. We will use Amazon S3. EFS is in beta, and it is available under our agreement with Anthropic, such as the Internal use only terms, the Commercial Terms of Service (https://www.anthropic.com/legal/commercial-terms) and the Service Specific Terms (https://www.anthropic.com/legal/service-specific-terms).

Three pieces of work on your side come before we connect anything in the Claude Console:

1. Change our cloud organization's policies so that select external accounts are allowed access.
2. Create the bucket together with its encryption key.
3. Create the roles through which Anthropic gets access to the bucket.

Please also answer two questions about the account.

*Can we have a dedicated one?* Anthropic recommends an account that contains this bucket alone and that no other Anthropic organization has used for customer-owned storage. An account that already holds other buckets is permitted, so tell us if that is the only option.

*Does anything clean it up?* Some test accounts run a cleanup job. The bucket stops working if something deletes the bucket, the key or the roles, so we need your confirmation that no automation removes any of them.

When the resources exist, we will connect the bucket in the Claude Console and confirm that Sealed Safety Data arrives in it. Choose names with care: the first use of the bucket ties it, along with its name, key and roles, to our Anthropic organization, and we should regard that as permanent.